**Q: Which tools does the PostHog connector give Claude for working with insights? I need the exact names.**

The Claude marketplace listing for the PostHog connector names six insight tools:

- `insight-create-from-query`
- `insight-get`
- `insights-get-all`
- `insight-update`
- `insight-delete`
- `insight-query`

Watch the spelling on the third one. It uses the plural, `insights-get-all`, while the other five start with the singular `insight-`. These tools sit behind a listing whose tagline is "Query, analyze, and manage your PostHog insights" and whose description says you can build and manage insights through natural conversation with Claude.